A developer at a logistics company built a custom connector with a tool that only looks up shipment status. Dispatchers using Claude Cowork report that they must approve it in each task, though it never changes any data.

The cause is the Team and Enterprise organization setting **Allow "Always allow" for connector tools**, which is off by default and governs whether members can skip per-task approval for write-capable connector tools. A read-only tool escapes this gate only when the connector annotates it as read-only. Most custom connectors don't annotate their tools, and on those connectors every tool is gated, lookups included. The developer can annotate the shipment lookup as read-only in the connector so that it becomes exempt. The alternative is for the organization to turn the setting on in **Organization settings > Cowork**, under **Permissions**.